**One follow-up after results are returned together**

"In San Francisco, CA, it's 12:32 PM, and the weather is sunny and 72°F." That reply from `claude-sonnet-5-5` needed just one more request once the client had sent the weather output and the time output together, as `tool_result` blocks in the same user message of the Claude Messages API. Both outputs came from placeholder Python functions, `get_weather` and `get_time`, with hard-coded values. The exchange was the last step of the recorded run in Anthropic's Claude Cookbook batch tool notebook, published March 5, 2025.